**What you need before Claude moves a test file to your MCP server**

Sending a real file between Claude and your remote MCP server's tool won't work with a connector that was added by URL, because a URL doesn't link the connector to a listing. Open claude.ai/customize/connectors/yours, remove that connector, and add it from the directory instead. The testing account also needs file transfers, a feature that runs on an experimental MCP extension. All of this depends on a published listing whose hosts Anthropic has approved, which you obtain by submitting your connector to the Connectors Directory.